An agent that searches and fetches the web reads pages nobody has vetted, and for that reason one Anthropic example withholds bash from it. Turning bash back on is allowed only when an approval surface is in place, according to the project's `CLAUDE.md`. The example is the analyst in the Chat SDK × Claude Managed Agents quickstart, whose `skill.md` explains the choice under "Why bash is off".